**Q: I keep hearing about dynamic workflows in Claude Managed Agents. Do I have to write the orchestration code that splits up the work myself?**

No, the agent writes that program. In a dynamic workflow, a beta feature of Claude Managed Agents announced on October 9, 2026, the agent produces a program that sends many agents out in phases. The program then merges what those agents bring back. For a review of hundreds of documents, for instance, the agent's program would dispatch other agents in phases and combine their results. The developer's part is to turn the feature on and to say in the system prompt when the agent should start a run.